"Key implementations by strategy" is a page in Anthropic's guide "The AI Investment Firm." It covers what is specific to each kind of investment firm when adopting Claude. The page makes two points: the right place to start with Claude depends on where a firm's people spend their hours, and every kind of firm also runs processes that the others don't. The guide's team pages work differently, since they apply to every kind of firm.